**I'm new to MCP. How do I log out of a server I signed in to from Claude Code, and is anything left behind?**

Run `/mcp` at the Claude Code prompt, select the MCP server, and pick **Clear authentication**. Claude Code then deletes the tokens it had stored for that server. It also asks the authorization server, the service that issued those tokens, to revoke them, but only if that authorization server supports revocation. One step may remain on your side. Some services keep a list of the apps connected to your account, and if the service you signed in to has such a list, remove Claude Code from it as well.